An Admin API key whose only scope is `read:plugins` gets a 404 if it asks the Claude API for a Plugin in an organization other than its own. The same happens to a `read:org_audit` or `read:compliance_org_data` key that was not created for all of a parent organization's linked organizations. For these keys, the one permitted organization value is their own organization's ID. The rule governs the `organization_id` query parameter of Get Plugin, the Plugins API endpoint `GET /v1/organizations/plugins/{plugin_id}` for Claude Enterprise organizations.